**What belongs in a judge's rubric**

The rubric in a Claude app eval is the text a model judge grades against, and it should consist of concrete, checkable claims. Two examples are "the response cites at least one source from the context" and "the response does not fabricate API parameters." A vague scale such as "rate helpfulness 1-5" should be avoided. The same standard holds whether the rubric is used pointwise, where the judge scores a single output, or handed to a pairwise judge, which picks the better of two outputs.